**`CLAUDE_CODE_MAX_CONCURRENT_SUBAGENTS` (Claude Agent SDK)**

`CLAUDE_CODE_MAX_CONCURRENT_SUBAGENTS` is the environment variable that limits how many subagents (agent instances spawned for subtasks) run at once. The default is up to `64`. At the limit, Claude Code refuses to spawn another and returns `Concurrent subagent limit reached`. That text shows up as a `tool_result` block in the message stream, and Claude receives the same block as the Agent tool's result. These details apply to TypeScript SDK v0.3.219 and Python SDK v0.2.127 and later.

```python
from claude_agent_sdk import ClaudeAgentOptions

options = ClaudeAgentOptions(env={"CLAUDE_CODE_MAX_CONCURRENT_SUBAGENTS": "5"})
```